Dmitri, a cloud engineer, is drawing a diagram of how his company's new Office assistant works. He knows that saved chats sit on each laptop, and he is unsure which arrow to draw for the moment an analyst asks for a workbook summary.

Claude for M365, Anthropic's set of add-ins for Excel, PowerPoint, Word, and Outlook, sends three things to the model endpoint that the deployment is configured for: the conversation text, any attachments, and the document content that Claude is asked to work with. The model endpoint is the service that runs Claude and returns its answers.

Dmitri's company uses a third-party platform deployment, in which the add-in points at the organization's own cloud. In that case the destination is the organization's own Vertex AI, Bedrock, Azure, or gateway endpoint. His company runs on Bedrock, so the arrow for this content goes from the laptop to its Bedrock endpoint.